When pressing Enter through the `key` member of the Claude API's browser use tool opens a new page, the result can carry both a short text acknowledgment and the tab's new URL. Results for tab management are stricter: answering `new_tab`, `switch_tab`, `close_tab` or `list_tabs` allows neither text nor an image, only a single block describing tab state. The block in both cases is `browser_state`. It is the entire content of those four results, and any other member of `browser_toolset_20260801` may add it next to its text or image.